Warehouse staff read the results of Ibrahim's stock search tool, but a nightly script also needs to process the same results. He would rather not build two separate tools.

The Node/TypeScript guide of the mcp-builder skill (anthropics/skills) recommends that an MCP tool support multiple output formats for flexibility. The guide covers v1 of `@modelcontextprotocol/sdk` and is only for projects that already depend on it, as Ibrahim's server does. The caller picks the format through a `response_format` parameter, validated with a Zod schema:

```typescript
enum ResponseFormat {
  MARKDOWN = "markdown",
  JSON = "json"
}

const inputSchema = z.object({
  query: z.string(),
  response_format: z.nativeEnum(ResponseFormat)
    .default(ResponseFormat.MARKDOWN)
    .describe("Output format: 'markdown' for human-readable or 'json' for machine-readable")
});
```

Markdown is the default and is meant for human-readable output, so the staff get it without asking. JSON is for machine-readable output, so the script sets `response_format` to `"json"`.